**How do I find out when a Claude model will go away?**

*We pin model versions in production and plan upgrades well ahead. Is there an official place showing how long each one sticks around?*

Anthropic's Model deprecations page, at https://platform.claude.com/docs/en/about-claude/model-deprecations, gives the lifecycle status and retirement commitments for every Claude model.

For the latest models, the commitments take the form of earliest dates. Claude Haiku 5.5 retires not sooner than October 7, 2027, and Claude Fable 5.2 not sooner than November 9, 2027. Claude Opus 5.6 and Claude Sonnet 5.6 both retire not sooner than December 21, 2027.

A model marked retired may still be available on other cloud platforms. Claude Sonnet 4.5, for instance, is retired except on Amazon Bedrock (bedrock-runtime).